**Testing /launch-design-process once**

`/launch-design-process` is what you type in Claude to run a saved skill of that name, a skill being steps written down for Claude, here the steps behind a launch design. Test it once after saving. Open a new chat in your brand project, the Claude project that holds your brand files and instructions. Name the same launch you originally designed for, type `/launch-design-process`, and compare the new design with the original one.